**Cloud environments page on claude.ai**

The Cloud environments page is the admin surface where Owners create organization-shared environments for members' Claude Code cloud sessions. Each shared environment sets the network access level, the environment variables, and the setup script. Owners can also turn off personal environments from this page. Two related choices live elsewhere: the organization's default environment is picked separately at claude.ai/admin-settings/claude-code, and the Projects page is where Owners turn Projects on or off for the organization.